`bootstrapOidc` ("Bootstrap OIDC parameters") is an object key in Claude Desktop on 3P, available since version 1.10628.0. It names the organization's OpenID Connect identity provider. The user signs in through a browser, and the resulting token is sent as Bearer to the bootstrap server, the endpoint that returns a per-user JSON config overlay. When the key is unset, the bootstrap sign-in uses a device code on the bootstrap server's own origin. It can be set only in an MDM profile or the local configuration file.